On a language-tutoring site, the login page already offers an email form and two other account providers. The developer has just added a way in through Claude, and her first draft tucked the link into the page footer, far from everything else. For signing in with Claude through Claude Platform OAuth (beta), the Claude sign-in button goes next to the application's other sign-in options. She should move it up into the same group as the email form and the other providers.

In the markup below, the comment stands for her existing options, the logo SVG is abbreviated, and `/auth/claude` is the sample back-end route that starts the sign-in. Anthropic's button CSS provides the styling.

```html
<div>
  <!-- existing sign-in options -->
  <a class="claude-button" href="/auth/claude">
    <svg ...>...</svg>
    Sign in with Claude
  </a>
</div>
```